Authentication options are narrower for some Claude directory connectors, which are MCP servers listed in Anthropic's directory after review. The restriction applies when the server has no single fixed address and each customer connects to their own URL, as with `{tenant}.mcp.example.com`. A developer planning a multi-tenant server should account for this trade-off: one listing serves every tenant, but the available authentication choices are limited. The listing choice that causes the limit is the URL pattern, used for servers with per-customer URLs.